**First draft of our Claude ticket routing prompt came out great. Can we skip straight to launch on Monday?**

Test it first. How well a classification prompt works is hard to know until you deploy it in a test production setting and run evaluations, and prompts often need testing and optimization before they're production ready.

You need two things prepared: a set of test cases, meaning tickets paired with their correct intent labels, and the success criteria and thresholds you established earlier. Run the prompt on the test cases through the Claude API and compare the results with those thresholds. Anthropic's example evaluation tracks accuracy and cost per classification, with 95 percent accuracy out of 100 tests as one sample threshold.